# The `metadata` field in Agent Skills

`metadata` is an optional field in the YAML frontmatter of an Agent Skills `SKILL.md` file. Its value is a map from string keys to string values. Clients can use it to store additional properties that the Agent Skills spec does not define. Making key names reasonably unique is recommended, so as to avoid accidental conflicts.

```yaml
metadata:
  author: example-org
  version: "1.0"
```